Priya administers Claude Code for a logistics company's engineers. Teams keep installing mods, add-ons whose hooks handle Claude Code events, and a few of them launch background programs that bog down laptops. Her current approach is a chat message asking people to uninstall the offenders after the fact. She would rather have them stopped before they ever run.

A policy mod does this. It is a mod that her organization lists in `prependPlugins`, and it can refuse another mod before that other mod loads. The example policy mod `acme-guard` blocks mods whose code calls `$.process.run`.

Priya can check her policy with `claude plugin test`, which needs no session, sign-in, or network. Her test file calls `tier('prepend')` to load the policy mod ahead of every other mod, and it supplies a second mod for the policy to allow or refuse.